**The Sourcegraph Plugin for Claude Code: An Overview**

The Claude plugin marketplace lists a Sourcegraph plugin that lets developers use Sourcegraph MCP from Claude Code. Its four headline areas are code search, navigation, history and Deep Search, and its scope is all of a user's repositories rather than a single project.

The plugin works by connecting to the user's own Sourcegraph instance via MCP. Once that link is in place, six kinds of capability are available from the terminal:

- semantic search
- keyword/regex search
- commit and diff history
- symbol navigation
- reference tracing
- Sourcegraph's Deep Search

These capabilities are delivered through twelve integrated tools, which span three categories: search, code navigation and analysis.

The marketplace listing names five kinds of work that the tools support. A developer can explore an unfamiliar codebase, or trace how a symbol, such as a function or a type, is used across repositories. Commit history can be used to investigate incidents. Code can be audited for security patterns. Finally, the impact of a refactor can be assessed before any changes are made. The listing presents all of this as work done directly from Claude Code, without leaving the terminal.